Dreaming, as presented in the description of the Code with Claude workshop "Agents that remember", is used to "batch-consolidate past transcripts into structured recall." Its input is an agent's transcripts from earlier sessions, which are consolidated as a batch, and its output is structured recall. In the workshop, participants turn to Dreaming after they have wired persistent memory onto a Claude agent.